# Timeline of a Zoom Recording Under Scheduled Archiving

This timeline traces the batch archiving example in the Recording & Transcription guide of the partner-built Zoom plugin for Claude (anthropics/knowledge-work-plugins).

**Once a day: the job starts.** The line `cron.schedule('0 0 * * *', downloadPendingRecordings)` runs the batch function daily.

**First step of each run: the window is set.** The function looks back 7 days. Both ends of the range are date-only strings, produced by keeping the part of an ISO timestamp before the `T`.

**Second step: recordings are listed.** A GET request to the user's recordings endpoint carries the range and an `Authorization: Bearer` header.

```javascript
const from = new Date(Date.now() - 7 * 24 * 60 * 60 * 1000).toISOString().split('T')[0];
const to = new Date().toISOString().split('T')[0];

const response = await axios.get(
  `https://api.zoom.us/v2/users/me/recordings?from=${from}&to=${to}`,
  { headers: { 'Authorization': `Bearer ${accessToken}` }}
);
```

**Third step: new meetings are archived.** The results are in `response.data.meetings`. Only a meeting whose `meeting.uuid` is not yet archived is passed to the archiving function.

```javascript
for (const meeting of response.data.meetings) {
  if (!isArchived(meeting.uuid)) {
    await archiveRecording(meeting);
  }
}
```

For storage, the guide has a separate example that streams a file straight from Zoom to Amazon S3. It fetches the file's `download_url` through axios with a Bearer token and `responseType: 'stream'`, then uses `response.data` as the body of the S3 upload.

**At 30-120 days: Zoom deletes its copy.** According to the guide, recordings auto-delete based on account settings, so the exact point within that range depends on the account. Downloading and archiving should be finished before then.